check-references is a skill in the OpenAlex plugin for Claude. It takes a reference list or a set of citations and checks them against OpenAlex, an index of scholarly research. Three kinds of entry get flagged: those that don't exist, those that don't match, and those that were retracted. The skill is meant for cases such as a user pasting a bibliography or citations.